# Deciding whether to open loopback for srt on Windows

Anthropic Sandbox Runtime (`srt`) can let sandboxed commands on Windows (alpha) reach local servers. This takes an install with `windows-install --allow-loopback` and `network.allowLocalBinding` set to `true`. Four questions bear on the choice.

**What listens on this machine's loopback?** The setting exposes services on `127.0.0.0/8` and `::1` across TCP and UDP ports, with only port `1` held back. It makes no difference who started a service or at what time, so a listener that appears after the install is reachable too.

**Does anything local forward traffic elsewhere?** A proxy or forwarder on loopback that carries traffic off the machine becomes reachable along with everything else. The sandbox's domain allowlist, its list of permitted hosts, does not cover that route.

**Which other applications use the install?** Although each session writes the key in its own configuration, the machine has exactly one mode. All sessions of all applications on that install must ask for it. If one application needs loopback open and another needs it closed, they cannot run on the same machine.

**Who is asking for it?** An application that embeds the library should take the value, and the decision to install with `--allow-loopback`, only from a place under the control of the machine's user or administrator. A project's own files never qualify. The library cannot see where its configuration came from, which leaves this check to the embedder.

Experience with other platforms carries over only in part. The exposure on Windows matches macOS with `network.allowLocalBinding` on. It does not match Linux, where the sandbox receives its own loopback instead.